**Comparison: mounting a file at creation or attaching it later (Claude Managed Agents, Ruby SDK)**

Timing decides how a file reaches a session in Claude Managed Agents (beta, under `client.beta`). Both routes start with the same upload, which takes a `Pathname` and returns an object with an `id`:

```ruby
require "pathname"
file = client.beta.files.upload(file: Pathname("data.csv"))
```

| | File known before the session exists | File arrives while the session is open |
|---|---|---|
| Call | `client.beta.sessions.create` | `client.beta.sessions.resources.add` |
| How the file is described | A hash inside the `resources:` array | Keyword arguments after `session.id` |
| Fields used below | `type`, `file_id`, `mount_path` | `type`, `file_id` |
| Return value | The new session | A resource with an ID such as `"sesrsc_01ABC..."` |

The first route mounts the file in the new session at the given path. Here `agent` and `environment` already exist:

```ruby
session = client.beta.sessions.create(
  agent: agent.id,
  environment_id: environment.id,
  async_tools: {type: "enabled"},
  resources: [{type: "file", file_id: file.id, mount_path: "/data.csv"}]
)
```

The second route suits a user who supplies another spreadsheet, uploaded as `second_file`, partway through the work:

```ruby
resource = client.beta.sessions.resources.add(session.id, type: "file", file_id: second_file.id)
```

Hold on to `resource`. Its ID identifies the attachment and differs from the uploaded file's ID. Detaching needs that resource ID together with the session ID:

```ruby
client.beta.sessions.resources.delete(resource.id, session_id: session.id)
```

To see what is attached at any moment, call `client.beta.sessions.resources.list(session.id)`, the third method in the namespace next to `add` and `delete`.